A report of members' spend limits can cover every period or only chosen ones. In the Anthropic Terraform provider, the `anthropic_effective_spend_limits` data source yields one row per period for which each member resolves a limit when no period filter is given. Narrowing the report to particular limit periods is the job of the optional `period` argument. Writing `period = []` does not mean "all periods"; that empty list matches no rows.

```hcl
data "anthropic_effective_spend_limits" "short_periods" {
  period = ["daily", "weekly"]
}
```